# Moni: An AI Assistant for Quality Assurance in Korean Home Shopping

Lotte Homeshopping is a large ecommerce company that Anthropic's customer case study describes as one of Korea's top home shopping operators. It specializes in sourcing trendy merchandise quickly and delivering it to customers. The company uses Claude to power Moni, an AI assistant that streamlines quality assurance (QA) processes and supports product partners 24/7.

The need for Moni came from the way products reach the market. Before any item could go live, partners had to verify test reports, documentation and regulatory compliance markings. That work produced a time-consuming back-and-forth between partners and Lotte Homeshopping's QA teams across multiple channels, and these communication bottlenecks caused significant delays in product launches.

Lotte Homeshopping spent several months evaluating numerous solutions, testing various platforms and AI providers. It settled on a combined solution in which Claude is deployed through Sendbird, a messaging platform. The two parts have separate jobs. Claude powers the conversational experiences, while Sendbird takes care of the messaging infrastructure, security and delivery mechanisms.

Within Moni, Claude is used for four kinds of work. It automatically analyzes and interprets guidance documents and test reports. It delivers consistent QA guidelines and responses across all partner interactions. It handles routine inquiries that previously required human specialists. And it provides round-the-clock support, which the case study credits with eliminating delays in partner communications.